**Decision guide: a one-shot container or a long-lived server for a Claude Agent SDK agent**

Docker hosting in the Claude Cookbook recipe "Hosting your agent" comes in two variants for a Python Claude Agent SDK agent. The deciding question is whether one invocation depends on an earlier one.

**Choose ephemeral mode (Tier 1a) when every run stands alone.** Ephemeral means one prompt and one container, which prints its result and exits. That suits job-shaped work such as invoice processing, nightly reports, batch translation or a one-off analysis. Any place that can run a CLI can trigger it, including cron, a queue worker or a step in CI.

**Choose hybrid mode (Tier 1b) when a person will reply to the answer.** A session is one conversation, and each `docker run` begins a new one, so an ephemeral container cannot handle a follow-up such as "expand on your second point." A chat-shaped agent needs a process that stays up, receives later messages and resumes the matching session for each.

Hybrid mode adds `hosting/server.py`, a FastAPI app of roughly 100 lines that does that job and nothing else. It exposes two routes:

```
GET /health → 200 {"status": "ok"}
POST /sessions/{session_id}/messages → 200 text/event-stream of SDK messages
```

The Docker, Modal and Kubernetes tiers all honor this same contract, so the choice of host leaves the HTTP interface unchanged.

One cost comes with the server: it authenticates nobody, so a gateway must handle auth ahead of it. For a customer-facing chat product, look at Claude Managed Agents first, since it supplies hosting, sessions and a UI out of the box.